A junior associate on the buy side reads a supply agreement and finds that the target's biggest customer must consent if ownership changes. She wonders how loudly to raise it. The diligence-issue-extraction skill in the corporate-legal plugin of Anthropic's claude-for-legal repository gives a calibration for teams whose house severity scheme is red/yellow/green. Under it, 🔴 Red marks a finding that affects deal value or structure. The skill's examples are a change of control requiring a major customer's consent, undisclosed material litigation, and an IP ownership gap. Her clause matches the first example, so it belongs in Red. The calibration applies only if the house scheme is red/yellow/green, because the severity field in each finding follows whatever scheme the team itself uses.